The `sub` claim of a JWT-SVID, the signed token a SPIFFE workload presents for Claude API federation, should hold the workload's SPIFFE ID. Two other claims in the decoded payload need the same inspection. `iss` should equal the OIDC Discovery Provider URL that you registered with Anthropic, and `aud` should contain `https://api.anthropic.com`. These checks are not specific to SPIRE: with another SPIFFE implementation, obtain the token through that product's CLI or Workload API client and decode the payload in the same manner.